**How to make the first draw call safely in Zoom Camera Mode**

Camera Mode in the Zoom Apps SDK Layers API overlays content on the user's own camera feed. It runs in CEF (Chromium Embedded Framework), which takes time to initialize, so draw calls made too early may fail. These steps follow the Layers API reference in the Zoom plugin's `zoom-apps-sdk` skill.

**1. Read the drawing area.** Camera Mode coordinates are raw pixels relative to the `renderTarget` dimensions, which default to 1280×720 and are configurable. The object returned by `zoomSdk.config()` holds the values:

```javascript
const config = await zoomSdk.config({ /* ... */ });
const rtWidth = config.media.renderTarget.width;   // e.g. 1280
const rtHeight = config.media.renderTarget.height;  // e.g. 720
```

**2. Draw inside an `onRenderedAppOpened` listener.** The reference calls this the best approach. The event fires when the rendering context is ready and is the best signal that CEF is initialized; from then on `drawParticipant`, `drawImage` and `drawWebView` are safe to call.

```javascript
zoomSdk.addEventListener('onRenderedAppOpened', async () => {
  await zoomSdk.drawWebView({ x: 0, y: 0, width: 1280, height: 720, zIndex: 2 });
});
```

**3. Or check the running context.** As an alternative, call `zoomSdk.getRunningContext()` and draw once `runningContext === 'inCamera'`.

**4. Keep a retry as the fallback.** This helper uses exponential backoff, waiting `200 * Math.pow(2, i)` milliseconds after failed attempt `i` and rethrowing the error when the last attempt fails:

```javascript
async function drawWithRetry(drawFn, maxRetries = 5) {
  for (let i = 0; i < maxRetries; i++) {
    try {
      await drawFn();
      return;
    } catch (error) {
      if (i === maxRetries - 1) throw error;
      await new Promise(r => setTimeout(r, 200 * Math.pow(2, i)));
    }
  }
}
```